**`IZoomVideoSDKRawDataPipeDelegate`**

`IZoomVideoSDKRawDataPipeDelegate` is the class that an app subclasses to receive a user's raw video in the Zoom Video SDK for Linux. The subclass overrides two callbacks: `onRawDataFrameReceived(YUVRawDataI420* data)` processes YUV420 frames, and `onRawDataStatusChanged(RawDataStatus status)` reports video on or off. An instance is passed to `subscribe` on the user's video pipe, the object returned by `GetVideoPipe()`, and `unSubscribe()` ends the subscription.

```cpp
class VideoDelegate : public IZoomVideoSDKRawDataPipeDelegate {
    void onRawDataFrameReceived(YUVRawDataI420* data) override {
        // Process YUV420 frame
    }

    void onRawDataStatusChanged(RawDataStatus status) override {
        // Video on/off
    }
};

videoPipe->subscribe(ZoomVideoSDKResolution_720P, new VideoDelegate());
videoPipe->unSubscribe();
```